**`gcloud auth application-default print-access-token` for List Workspace Rate Limits**

`gcloud auth application-default print-access-token` prints an access token from gcloud application default credentials. On Google Cloud (Anthropic managed), that token authenticates requests to List Workspace Rate Limits, the Claude API's beta endpoint that lists a workspace's rate limits. Shell command substitution places the token in the header:

```bash
-H "Authorization: Bearer $(gcloud auth application-default print-access-token)"
```

The request uses this Google Cloud token rather than an Anthropic API key, although the header keeps the same `Authorization: Bearer` form.